**Worked example: tab completion for the `ant` CLI across four shells**

A team uses `ant`, the Claude API's command-line tool, and its four members each prefer a different shell. Since `ant` exposes every API resource as a subcommand, they want completion for those commands. The CLI ships completion scripts for bash, zsh, fish and PowerShell, and `ant @completion` followed by a shell name generates one.

The bash user redirects the script into the completion directory:

```bash
ant @completion bash > /etc/bash_completion.d/ant
```

The fish user writes it under their configuration folder:

```bash
ant @completion fish > ~/.config/fish/completions/ant.fish
```

For zsh, the file is named `_ant` and goes in the first `fpath` directory. A shell restart follows, or the second command below does the job instead:

```bash
ant @completion zsh > "${fpath[1]}/_ant"
autoload -U compinit && compinit
```

PowerShell departs from the pattern in two details: `@completion` is wrapped in single quotes, and the shell argument is `pwsh`. This line loads completion:

```powershell
ant '@completion' pwsh | Out-String | Invoke-Expression
```

That teammate wants completion in future sessions too, so they also run:

```powershell
ant '@completion' pwsh >> $PROFILE
```

With completion in place, each person can work with subcommands such as `ant messages create`, using the CLI's output formatting, response filtering, and YAML or JSON file input.